**When an MCP elicitation reply carries form data**

An accepted URL-mode elicitation in the Model Context Protocol (MCP), version 2026-07-28, comes back as `{"action": "accept"}` with no data, because out-of-band mode responses leave it out. Submitted values reach the server only if two conditions hold: the `elicitation/create` request used `"form"` mode and the user accepted. Declined and cancelled replies have none either. The values follow the requested schema and arrive in the `content` field of `ElicitResult`:

```json
{"action": "accept", "content": {"name": "octocat"}}
```